**Seeing formulas as math in Claude's VS Code responses**

Formulas written inline as `\(…\)` or `$…$` began displaying as rendered math in Claude's replies inside VS Code. So did block formulas marked with `$$` or spread over several lines between `\[` and `\]`. The feature behind all four notations is LaTeX math rendering, which Claude Code 2.1.301 brought to VS Code on October 15, 2026.